Priyanka runs a small advisory practice and already uses Claude for drafting. She wants to know whether the software her firm uses for client work can be reached from inside a Claude conversation, so that she does not have to switch between windows.

Her firm uses Nevis, which has a listing in the Claude marketplace. The listing carries Nevis's own description of itself as "The AI platform for wealth management." What Nevis offers there is an MCP connector, an add-on that exposes Nevis's tools to Claude and lets a user work with Nevis from Claude.

To begin, Priyanka opens the listing at claude.com/marketplace/plugins/nevis and selects "Add to Claude," which opens in a new tab. She needs an active Nevis account for the connector to work.